To return to an earlier moment in a Claude Code session and give Claude a different prompt, a user can pick any previous message and resume from it. Everything said after that message is removed from the context, so the model no longer sees those later messages when it responds. There are two ways to do this: press Esc twice, or run the `/rewind` command.